Any number that appears in a column on a Claude for Manufacturing page is set in the monospace font together with `font-variant-numeric: tabular-nums`. That covers currency, minutes, counts, quantities, table dates, work order numbers and part numbers. Running prose takes the body font, while page titles and section headers, and nothing else, take the display font at weight 600. These assignments are the type rules of the plugin's artifact style guide, `shared/artifact-style.md`.